**Extensions vanish, or unsigned ones load**

Oluwaseun supports two business units. On the third-party deployment of Claude Desktop, extensions suddenly turned off. On the standard deployment, an unsigned extension loaded even though his profile demanded signatures. He had not edited either profile in months.

Both profiles used former key names. Claude Desktop v2.37337.1 (2026-10-13) made `isDxtEnabled` and `isDxtSignatureRequired` unrecognized keys: the settings no longer applied, and the deprecation notice no longer appeared. The replacements are:

- `isDesktopExtensionEnabled` for `isDxtEnabled`. Until it was set, extensions were off on third-party deployments and allowed on standard deployments.
- `isDesktopExtensionSignatureRequired` for `isDxtSignatureRequired`. Until it was set, unsigned extensions loaded.

Oluwaseun renames both keys in each managed configuration profile and redeploys. Because no deprecation notice points at the old names, he also searches his other profiles for `isDxt`.